A silent failure can follow an upgrade to Anthropic's Python SDK 1.0: tracing or mocking tools built on httpx, such as OTel, Sentry or respx, no longer see the SDK's traffic, and nothing raises an error to say so. Version 1.0 runs its HTTP layer on httpx2, an API-compatible fork of httpx. Anthropic's instruction for applications that depend on these tools is to run one line when the program starts:

```python
httpx2.alias_httpx()
```